**`/budget-impact`: a slash command that leads to a subagent**

`/budget-impact` is a custom slash command in the Claude Cookbook's chief of staff example, built with the Claude Agent SDK for Python. A custom slash command is a predefined prompt template that a user triggers with shorthand. This one expands to a full prompt defined in `.claude/commands`, and that prompt guides the main agent to invoke the financial-analyst subagent defined in `.claude/agents`. Slash commands are user-facing shortcuts and add no new agent capability. The example sends it through its own `send_query()` function:

```python
from chief_of_staff_agent.agent import send_query

result, messages = await send_query(
    "/budget-impact hiring 3 senior engineers. Save your insights by updating the 'hiring_decision.md' file in /output_reports or creating a new file there",
    output_style="executive",
)
```